**Checking a home-built search agent against published numbers**

Priya, a research engineer, wrote her own web-research loop on the Claude Messages API. Her results on hard search questions look lower than the scores she has seen published for Claude, and she cannot tell whether her loop is to blame.

The Claude Cookbook has a recipe for this: "Reproduce Claude's agentic search benchmark scores in the Messages API", published in June 2026. It builds a harness, the code that runs the model through a benchmark, on the Messages API and reproduces the published DeepSearchQA and BrowseComp scores. The harness relies on three features: programmatic tool calling (Claude writes code that calls tools in the code execution environment), server-side compaction, and task budgets. Priya can run the recipe's harness as a baseline and then check which of those three her own loop lacks.